**Side by side: the tokenizer change and the account rule in Claude Haiku 5.5**

Among the behavior changes between Claude Haiku 4.5 and Claude Haiku 5.5, two differ sharply in reach. One concerns how many tokens a piece of text counts as. The other concerns thinking blocks, the `thinking` content blocks in which the model's reasoning is returned, and which accounts can use them.

| | Token counts | Thinking blocks and accounts |
| --- | --- | --- |
| What happens on Claude Haiku 5.5 | Identical text counts as approximately 30 percent more tokens than on Claude Haiku 4.5 | A block works in the account that produced it or in an account linked to that one, and nowhere else |
| Who is affected | Anyone who measures or budgets in tokens | Only those who store conversations and replay them through a different account |
| Qualification | The exact increase varies with the content | A linked account can also use the blocks |
| Response | Recount prompts, then revisit `max_tokens` and cost estimates | Replay each conversation through the account that produced it |

The first change is numerical. Request and response shapes are independent of the tokenizer, so code that builds `messages` or parses content blocks needs no edits for this reason, while limits, usage charts and estimates all shift.

The second change is narrow. An application that continues its conversations in one account never meets it, and neither does one that stores nothing. It comes into play when a saved Claude Haiku 5.5 conversation is sent again under another account. If that account neither produced the blocks nor is linked to the one that did, the blocks don't work there.